Six agronomists at a seed cooperative share one group in Claude Enterprise. A developer building a cost view adds their spending together, compares the total with the group's cap and paints the row red, yet all six keep working without interruption.

The view models something that doesn't exist. A group spend limit, reported by the Spend Limits API as `source` value `rbac_group`, is a per-member default and not a pooled budget. Each agronomist who inherits it is gated against their own spend, so the sum across the group is never what gets checked.

The fix is one comparison per person. `GET /v1/organizations/spend_limits/effective` returns each member's resolved limit and period-to-date spend, and the view should set those two values side by side. Group limits apply only in organizations that use group-based limits, and only to members without a per-user override.